Mirela has sent two pull requests to the anthropics/claude-agent-sdk-python repository, and both came back red from CI over lint complaints she could have fixed in seconds. She has started keeping a sticky note that says "lint first" and still forgets.

The Claude Agent SDK for Python repository has a setup step for contributors that replaces the sticky note. Its initial setup script installs git hooks:

```bash
./scripts/initial-setup.sh
```

The script adds a pre-push hook, which is a check that git runs before a push goes out. This hook runs lint checks that match the project's CI workflow, so Mirela meets the lint complaints on her own machine before her commits leave it. The step is meant for people contributing to the SDK project itself.